Sending a tools array that contains only the new tool would leave a Claude Managed Agents (beta) session with just that entry, since an update swaps in the supplied array whole. A developer who wants the current tools plus one more needs the current list as a starting point. The safe route is to `GET` the session, extend its tools array locally, and `POST` the result back. That final step is `sessions.update()`, which also needs the session to be `idle`.